To avoid failed writes, a developer at a museum ticketing vendor added a preflight check: list where a Claude configuration is attached, confirm that only Slack channels appear, then edit. The check passes, yet the edit is refused because of an attachment that the list never showed.

In the Claude Tag API, which is in beta and open only to Claude Enterprise organizations, that list is made of Bundle targets. A target records one Bundle attached to one Slack channel or Slack workspace. Most unsupported attachments, such as one to a project or to an Enterprise Grid as a whole, have no Bundle target, so the Bundle's target list might omit them.

A clean-looking list therefore doesn't prove the Bundle is editable. The code should handle `400` with `bundle_attachment_not_supported` on the write itself and pass that change to someone who can make it in claude.ai.